A plugin author is puzzled. Her marketplace entry passes the Claude command-line validator on her laptop, yet the pull request fails in CI on a rule she has never seen.

The explanation lies in how the `validate-plugins` action from anthropics/claude-plugins-community is layered. The first layer is the canonical schema, step 20, which runs `claude plugin validate` and tracks upstream because the CLI is freshly installed each run. The second is a set of security and policy invariants, step 11, which is static by design. The third is per-plugin quality, steps 30, 40 and 41, which use the same CLI.

Her failure came from step 11. Those invariants are intentionally stricter than the canonical schema. They do not follow upstream changes and instead serve as the organization's policy floor, so an entry can satisfy the CLI and still violate one of them.